The `stakeholder-summary` skill (commercial-legal plugin, Anthropic's claude-for-legal repository) lists what Claude should leave out of a contract summary for a business reader. Section numbers, defined terms in quotes and the word "notwithstanding" are excluded. So is the word "indemnification," which is replaced by "they cover us if" or "we cover them if." Risk matrices with colored dots are omitted unless this stakeholder has specifically asked for them before. Caveats that the summary isn't legal advice are dropped too, because the stakeholder knows who sent it.